The owner of a small translation agency is writing an internal FAQ about the tools her staff use. One entry stumps her: after a translator asks Claude in Word to polish a paragraph, how long do the request and the answer stay on the server side?

For Claude for Word, the Word add-in for Pro, Max, Team, and Enterprise plans, inputs and outputs are deleted on the backend within 30 days of receipt or generation. Her entry needs two qualifications to be accurate. First, the 30-day limit has exceptions, which are outlined in Anthropic's privacy article "How long do you store my organization's data?". Second, data is cached for a number of hours after deletion, so that users can still access context in documents they closed recently.

Her FAQ can state the 30 days, link that article for the exceptions, and mention the caching.